**Q: I've worked with plenty of REST APIs, so I assume that updating a service account's workspace membership in the Claude API is a PATCH or a PUT. Correct?**

No, it is a POST. The Update Service Account Workspace Member endpoint is:

```
POST /v1/organizations/workspaces/{workspace_id}/service_accounts/{service_account_id}
```

Create Service Account Workspace Member also uses POST, and the path tells the two apart: the update path ends in `{service_account_id}`, while the create path stops at `service_accounts`. The update call requires an OAuth access token with the `org:admin` scope, obtained from `ant auth login --scope org:admin` or a workload identity federation rule. Admin API keys are not accepted.